**Checking written work in an Agent Skill that has no scripts**

Drafted content can be validated in an Agent Skill on Claude Platform without running any program. The Skill tells Claude to write a draft, then compare it with a checklist covering consistent terminology, standard example format and required sections. Each problem gets noted with a specific section reference, the text is revised, and the checklist is applied again. Finalizing waits until every requirement is satisfied. This is the validation loop, with a reference document such as `STYLE_GUIDE.md` serving as the validator that Claude reads and compares against.